**Q: Writing our disaster recovery runbook for self-hosted Claude Managed Agents. Anything special about scheduled deployments in a restore?**

Yes, add a step between restoring and starting up. A restore undoes any pauses and archives made after the backup was taken, so schedules that you had deliberately stopped can begin running again. Suppose the backup dates from Monday and on Wednesday you archived a departed colleague's deployment. Restoring Monday's backup reverses that archive.

The order for the runbook is:

1. Restore the backup.
2. Pause the restored schedules.
3. Only then start a server.